**Worked example: searching a shop with the browser use tool**

This walkthrough follows one possible sequence of calls to the browser use tool (`browser_toolset_20260801` on the Claude Messages API). The application's executor, the code that controls its own browser, carries out each call and returns the result.

**Step 1: open the site.** A `navigate` call arrives with this input:

```json
{ "url": "example.com" }
```

The URL has no scheme, so the executor loads it as `https://`. A scheme other than `http` or `https` would be refused with an error result. The reply is a short acknowledgment, and because the tab's URL changed it also carries a `browser_state` block.

**Step 2: locate the search box.** `find` receives `{ "query": "search field" }` and returns up to 20 matching elements, each tagged with a reference such as `[ref_2]`, in the format of `read_page`.

**Step 3: click it.** `left_click` accepts either a coordinate or a referenced element as its `target`, so the reference works directly. If the box already held a line of text, `triple_click` would typically select it. All five click members, including `right_click`, `middle_click` and `double_click`, also allow a `modifiers` chord such as `"shift"`.

**Step 4: enter the query.** `type` with `{ "text": "desk lamp" }` enters that literal string at the current focus. Submitting takes `key` with `{ "text": "Enter" }`, since `key` presses keys rather than typing their names.

**Step 5: refine the results.** `form_input` sets values directly on a referenced element (a `RefTarget`). An "in stock" checkbox takes the boolean `true`, while a sort dropdown takes an option's value or its visible text.

To return to the previous page, `navigate` accepts `"back"` as its `url`, alongside `"forward"` and `"reload"`.